**Outer `type` and inner `error.type`**

`type` appears twice in an error body from Claude Managed Agents (beta), which follows the standard Anthropic API error format. At the top level its value is `"error"`, marking the body as an error. One level down, `error.type` names the kind of failure, such as `invalid_request_error`, and sits beside `error.message`, a description of what went wrong.

```json
{
  "type": "error",
  "error": {
    "type": "invalid_request_error",
    "message": "Description of what went wrong"
  },
  "request_id": "req_011CRv1W3XQ8XpFikNYG7RnE"
}
```